The Customer.io connector's listing in the Claude marketplace describes a confirmation step for changes. It says that before any write or delete, Claude names the account and workspace it will change and waits for the user's yes. It adds that the server refuses a call whose names don't match. Writes can also be previewed with a dry run first.